**Approval for artifact pages that call connectors or download files**

A status board that pulls fresh data through MCP connectors is a page with connector calls, and other pages involve file downloads. When Claude Code is about to publish an artifact (a live page on claude.ai) and the publish declares abilities like these, it asks you first, or has the classifier review it in auto mode. This check operates outside `bypassPermissions` mode. The term for what such a publish declares is runtime capabilities.